**Transcripts cut in half "to be safe"**

A local news tool summarizes town council meetings from full transcripts. It was prototyped on the Claude API, where entire meetings fit in one request. When production moved to Google Cloud, a cautious developer added a step that discards the second half of long transcripts, fearing the new route would accept less text. Summaries now miss the final votes.

The relevant limit is the context window, the amount of text, measured in tokens, that a model can work with in a request. On Claude Models on Google Cloud (Anthropic managed), which is the Claude API run by Anthropic and reached through a Google Cloud project, context window sizes are the same as on the Claude API.

As long as production calls the same model as the prototype, the extra trimming can be removed. Each model has its own limit, so check again after switching models.